**Timeline: one Zoom meeting as an integration sees it**

This sequence follows the "Meeting Details with Event Subscription" guide in the partner-built Zoom plugin for Claude. The pattern combines Zoom's REST API, which the application calls, with webhooks, which are event messages that Zoom delivers to the application.

**Before any event arrives.** The application fetches the meeting details through the REST API. The guide recommends doing this first so that context is in place when events come in. It also advises retry logic around such calls, since REST API calls may fail transiently.

**The host starts the meeting.** A `meeting.started` event arrives with `id`, `topic`, `host_id` and `start_time` as its key fields.

**A user joins.** `meeting.participant_joined` reports `participant.user_id`, `participant.user_name` and `participant.join_time`.

**An event may arrive again.** Webhooks may be delivered multiple times, so the guide says to handle events idempotently. Idempotent handling means that processing a repeated event leaves the same result as processing it once.

**During the meeting.** An application that needs live audio or video at this stage is pointed to the plugin's related Real-Time Media Streams use case.

**The user leaves.** `meeting.participant_left` gives `participant.user_id` and `participant.leave_time`.

**The meeting ends.** `meeting.ended` closes the sequence with `id`, `end_time` and `duration`.

**Afterwards.** Downloading recordings once a meeting has ended is the subject of the related Recording & Transcription use case. A third related use case, Meeting Automation, covers creating and managing meetings programmatically.